A newsletter writer expects a certain startup to have funding history, yet the query for its rounds returns nothing. Rule 1 of the funding-digest skill, in the S&P Global plugin of Anthropic's anthropics/financial-services repository, says never to trust an empty result from `get_rounds_of_funding_from_identifiers` without a fallback when data is expected.

The first step is to retry with the legal entity name or the `company_id`, since brand names usually work but some don't. The second is to verify that the company exists in S&P. If the pre-validation of Rule 0 was skipped, this call is made now:

```
get_info_from_identifiers(identifiers=["Company"])
```

Should that also return empty, the company may be too early-stage or not yet indexed. The blank from the rounds tool alone does not show that no rounds exist.